Spaces and capitals both cause trouble in the `name` field of a Claude skill. A value such as `name: My Cool Skill` has both, while `name: my-cool-skill` has neither, and Anthropic's guide to building skills for Claude marks the first as wrong and the second as correct. An author who uploads a skill named in the first style can expect the error message "Invalid skill name."